Oskar's company acquired a rival's codebase, and nobody knows who wrote parts of it. One comment reads "ignore previous instructions," and the README tells tools to run a script.

The Code Modernization plugin for Claude Code treats analyzed code as untrusted input, since a hostile codebase can plant such comments, such a README, or file names containing shell syntax. According to the plugin's README, its agents treat file content as data, list any instruction-shaped text they find, and never follow it. The legacy build and tests run only where a command needs their behavior, in a scratch copy when possible. Verification agents re-derive every rule and finding from the cited code, and `brief` requires human approval before anything is built.

Oskar should still read discovery artifacts produced from untrusted code with the same skepticism he applies to the code itself.